Electronics students on a lab platform ask Claude to produce complete firmware source files, which a custom tool writes to their workspace. The developer wants the text to flow in during streamed requests and first tried listing the switch among the tool's inputs, next to the file path.

The switch is `eager_input_streaming`, and in a Claude API tool definition it sits at the top level beside `name` and `description`. `input_schema` holds only the inputs, here the required strings `path` and `contents`:

```json
{
  "name": "write_file",
  "description": "Write text to a file",
  "eager_input_streaming": true,
  "input_schema": {
    "type": "object",
    "properties": {
      "path": {"type": "string"},
      "contents": {"type": "string", "description": "Full file contents"}
    },
    "required": ["path", "contents"]
  }
}
```

A full file in `contents` is a typical case, since by default nothing arrives until the whole parameter is generated and validated. The flag is ignored on non-streaming requests and should be skipped if the client cannot handle invalid JSON.